A setup token lets the setup component of a Claude Enterprise MCP tunnel add its certificate authority (CA) to the tunnel. Revoke the token as soon as setup passes, since a running install doesn't need it. Until it is revoked or expires, its holder can add or revoke a CA on the tunnel. An Owner revokes it under **Setup tokens** on the tunnel's page in claude.ai.